**Validity limits of a `fallback_credit_token`**

A `fallback_credit_token` comes from a Claude Fable 5 request that safety classifiers blocked, and it lets a client-side retry bill the cached prefix at the cache-read rate. Three conditions bound its use. The redeeming request must go to Claude Opus 4.8, it must occur within 5 minutes of the blocked request, and it must originate from the same organization and the same workspace as that request.